**Q: Reviewing a PR that removes `prefix_mismatch_behavior` because "the default is fine." Approve?**

No, ask for the field to stay. It tells the Claude API what to do under preserved thinking when a replayed `thinking` block no longer matches the `system` prompt, `tools` and messages before it. There is no single default to rely on: the defaults differ by model and by surface. What you observed on Claude Fable 5.1 on one surface may therefore not hold elsewhere.

An unset field can also mean that the prefix check is recorded but not applied, so successful requests prove little. Choose `"error"` (fail the request) or, as a stopgap, `"drop_block"` (drop the affected reasoning and keep serving), and set it explicitly.